**Is `setGlobalPropagator` redundant once a TracerProvider exists?**

*A reviewer flagged the `propagation.setGlobalPropagator(...)` call in my Anthropic TypeScript SDK tracing setup as duplicate work. His view is that the provider already handles it. Who's right?*

You are, so leave the call in. `TracerProvider` from `@opentelemetry/sdk-trace` registers no propagator of its own. The propagator is what the Anthropic SDK relies on to send the `traceparent` and `baggage` headers, and it uses the one you register through `propagation.setGlobalPropagator`. That makes it a separate, deliberate step next to the provider registration:

```typescript
trace.setGlobalTracerProvider(provider);
propagation.setGlobalPropagator(
  new CompositePropagator({
    propagators: [new W3CTraceContextPropagator(), new W3CBaggagePropagator()],
  }),
);
```

`trace` and `propagation` come from `@opentelemetry/api`. The three propagator classes come from `@opentelemetry/core`.